Each result gets a plain met-or-not-met answer when latency work on a Claude API application has a numeric goal. Reaching that answer depends on having enough timed tasks to support the requested percentile, so the data is checked for that first, and the changes tried earliest are those affecting that percentile. Hitting the goal does not commit anyone to further tuning, which is left to the developer. `/claude-api latency-optimize` works this way with a goal like "p90 under 10 s".